**Q: Ops question on Claude Code 2.1.293: any changes to telemetry volume or to how the self-hosted runner polls?**

There was one change to each. On the OpenTelemetry side, Claude Code 2.1.293 limited `claude_code.at_mention` logging to at most 100 agent events and 100 MCP-resource events each time a prompt is read.

For the self-hosted runner, the orchestrator was changed to sleep 4 to 6 seconds between polls instead of a constant 5 seconds. The stated purpose concerns setups with several replicas for one environment: with a varying wait, those replicas stop polling at the same moment.